# Worked example: a macOS fleet with locks in the wrong place

An administrator manages Macs that only run Claude Desktop 2.16120.0, with Claude Code v2.1.282. A managed-preferences plist carries the Claude apps gateway login keys and `parentSettingsBehavior: "merge"`, which lets Claude Desktop pass parent settings to Claude Code. The five `allowManaged*Only` locks exist only in `managed-settings.json`. The plist outranks that file, so it is the winning managed source. `managedSourcesBehavior` is unset.

**What the file's locks still do.** The sandbox locks `allowManagedDomainsOnly` and `allowManagedReadPathsOnly` apply from below the winner. `allowManagedPermissionRulesOnly` blocks allow rules and `additionalDirectories` from the parent.

**What they don't do.** `allowManagedHooksOnly` has no effect from the file, and the permission lock doesn't touch the developer's own rules. By default both need the winning source.

**What still arrives from a host.** If Claude Desktop's managed configuration turns user-added plugin marketplaces off, it sends a `strictKnownMarketplaces` allowlist, which Claude Code honors because the plist sets none. A parent's `forceLoginOrgUUID` would also be honored while the applied managed settings have no org UUID; one set there would block it and be enforced instead. Gateway sign-in doesn't check that key.

**The fix.** An OS policy replaces the file for most keys by default, so the administrator places the complete set of locks, allowlists, and opt-in in both the plist and the file. The same advice covers an HKLM registry policy on Windows, where Claude Code can use the file if it can't read the registry. The copy should include `denyRead` along with `allowRead`, because `allowRead` only re-allows paths otherwise denied, for example by a managed `denyRead` or the list of credentials hidden by default.